**Q: Our Postgres has `max_connections` set to 50. Can the Claude apps gateway have all 50? A worked example would help.**

No, some of those are already taken. Subtract what the database reserves and what other clients hold. PostgreSQL reserves `superuser_reserved_connections`, three by default, and a managed service can reserve more, so check your provider's documentation.

Suppose that other clients hold two connections. The Claude apps gateway then has 50 − 3 − 2 = 45 left.

Next, work out the demand. With an autoscaling maximum of six replicas, rolling updates that start at most two extra replicas, and the default `store.max_connections` pool of five per replica, the gateway needs (6 + 2) × 5 = 40 connections. Because 40 is below 45, the total fits.